Because content can be added to a Claude project at any later point, there is no need to cover every kind of work on the first day. A person who is tempted to build one catch-all workspace does better to pick a specific use case, for example drafting job descriptions, and grow the project from there. For projects in the Claude apps, which are dedicated environments for a particular work stream, this recommendation is summed up as starting focused and then expanding.